Enterprise Frontier Safeguards (EFS) does not restrict an AWS account to a single connected bucket. With this beta Zero Data Retention offering for Claude, you can connect more than one bucket in the same account as customer-owned storage. The requirement is on how each bucket is deployed: it needs its own CloudFormation stack or its own Terraform folder.